A developer on a bank's internal platform team is documenting which callable functions a credit data connection would expose to Claude. He needs the exact names, spelled correctly, for his team's wiki.

The Claude marketplace listing for Moody's Credit MCP names 15 tools. Sorted by the verb that begins each name, they are:

```
findEntity

getEntityPeers
getEntityCreditOpinionSummary
getEntityCreditUpgradeDowngradeFactors
getEntitySectorOutlook
getEntityCountryProfile
getEntityRatings
getEntityCreditOpinionOutlook
getEntitySwot
getEntityEsg
getEntityScorecard

searchAllDocuments
searchEntityEarningsCall
searchEntityDocuments
searchNews
```

One tool starts with `find`, ten start with `getEntity`, and four start with `search`. Two pairs are easy to confuse when copying: `getEntityCreditOpinionSummary` and `getEntityCreditOpinionOutlook` are separate tools, as are `searchAllDocuments` and `searchEntityDocuments`. The developer can record these 15 names as the tool set that Moody's Credit MCP lists.